**The server log mentions no login rejection and no dropped connection, yet the `database` check is `failed`. What now? This is self-hosted Claude Managed Agents under Docker Compose.**

Look at reachability next: check whether the server can reach the database at all. A `not_ready` answer with `database` in the state `failed` points to one of two things, a login that the database rejected (a wrong password is one example) or an open connection that broke. The server's log is where you find out which:

```bash
docker compose logs -f cma-server
```

Since yours shows neither, the path between the server and the stack's PostgreSQL database is the remaining thing to examine.